**`dontAsk` permission mode in Claude Code**

`dontAsk` makes Claude Code auto-deny every call that would otherwise show a permission prompt. In some setups, a mod the user installed can still approve some of those calls. Several things keep running: file reads in the working directories, other actions that need no approval, and tools pre-approved through `/permissions` or `permissions.allow` rules. One exception cuts the other way: `AskUserQuestion` and some other calls are denied in this mode even when the user has allowed them.